A running coach has two plans for the custom phone panels that Claude builds. He wants to make one and send copies to his whole club, and he wants another fed by a health app.

Both plans meet limits that Anthropic listed when it announced Claude's Home Screen widgets on December 14, 2026. At that date, widgets could not yet be shared, so he could not send his to club members. Most health and finance connectors, which link Claude to apps of those kinds, were not supported, so his health app might not work as a widget's connected app.

Anthropic also warned that widgets were in beta and that Claude may not get one right on the first try. If his first result is off, he can ask Claude to change it.